Rosa maintains a payments service whose pull requests are scanned by the Claude Security Plugin's GitHub Action. Her company already uses Claude through Amazon's cloud, and she wants the scans to go there instead of through a stored Claude API key. She wonders whether the workflow needs a rewrite.

It does not. The action, `anthropics/claude-plugins-official/plugins/claude-security`, supports other authentication methods, and each changes only a few lines. For Amazon Bedrock, Rosa adds `id-token: write` to `permissions`, adds an AWS credentials step, and swaps the key for `use_bedrock: "true"`. The action's other inputs stay.

```diff
 permissions:
   contents: read
+  id-token: write

       - uses: actions/checkout@v5
         # ...

+      - uses: aws-actions/configure-aws-credentials@v4
+        # ...

       - uses: anthropics/claude-plugins-official/plugins/claude-security
         with:
-          anthropic_api_key: ${{ secrets.ANTHROPIC_API_KEY }}
+          use_bedrock: "true"
+          # ...
```

The `# ...` comments stand for the remaining settings, which the plugin's CI guide gives in full for each method.